"We beat the broken run, so ship it," writes a teammate on a ski-resort trip concierge built with Claude Mythos 5.1. The broken run was the old code with earlier reasoning being discarded, and the new code scored higher.

That comparison uses the wrong yardstick. On the Claude API, preserved thinking invalidates thinking blocks that follow an edited turn, and the three-arm protocol validates a fix on one frozen set of eval inputs. Arm 2 is the unfixed harness with `drop_block` set in the eval runner's configuration, which drops invalid blocks so their cost can be measured. Arm 3, the fixed harness with `drop_block`, has to score within noise of Arm 1, the eval's existing score for the original harness, not Arm 2.

Arm 1 is a clean baseline only if its runs got no 400s from this check. Arm 3 must also show no `prefix_binding_mismatch` entries.